A domestic worker who needs workplace guidance at any time of day, in either Spanish or English, can get it from a Claude-based tool that passes high-stakes questions on to a trusted human expert. The tool is Ask Aya, from the National Domestic Workers Alliance. In Anthropic's customer listing, the Alliance appears in the Beneficial Deployments category as a small North American user of Claude for Nonprofits.